A developer runs a recipe-planning assistant on Claude Opus 5.5 and suspects that her code changes earlier parts of a chat between requests. She has been opening two request logs side by side and comparing them by eye, which takes hours.

The concern is preserved thinking: on this model, each `thinking` block's `signature` records the system prompt, tools and messages that preceded it, and editing any of them invalidates later reasoning. Anthropic's preserved-thinking migration script `prefix_diff.py` automates the comparison. She stores one conversation per `.jsonl` file, one exact request body per line in send order, then runs:

```text
python3 shared/preserved-thinking-migration/prefix_diff.py captures/conversation-0001.jsonl
```

The script takes each pair of consecutive requests in that file and reports whether already-sent content was edited between them.